Removing a repository from a Claude Tag Bundle through the Claude Tag API (beta, Claude Enterprise only) is done with an update: send the repository's list without it. An empty list removes every entry. Check beforehand for access that the removal leaves, such as access through another Bundle. This Python call drops `acme/api` from a write access list of `acme-labs/*`, `acme/api` and `acme/web`:

```python
result = client.beta.organization.claude_tag.bundles.repositories.update(
    "capp_011CZkZjLP1cWxj5EtMmdgbq",
    repositories=["acme-labs/*", "acme/web"],
)
```